To get a large backlog under control after taking on a new team, an engineering leader at Anthropic split the work between two sets of AI agents. The first went through the items, checked for an owner and scored unowned ones by complexity, while the second wrote code changes for those rated medium or low. Humans initially looked at each decision the agents made. Later the agents were taught to bring decisions needing human input straight to people, which kept a human involved in every hard tradeoff. The account appears in Anthropic's June 24, 2026 article "Building effective human-agent teams."